The STS source identity is the label Anthropic sets on each session when it assumes the review role of a customer-held Amazon S3 bucket under Enterprise Frontier Safeguards (EFS) on Claude Platform. It names the session's job, and AWS CloudTrail records it. The review role's trust policy allows three values, including `anthropic-efs-review-cases` and `anthropic-efs-review-removal`:

```yaml
sts:SourceIdentity: [anthropic-efs-review-cases, anthropic-efs-review-responses, anthropic-efs-review-removal]
```